cocounselsupport@tr.com is the support email for CoCounsel Legal, and entitlement or access questions are directed there. The `cocounsel-legal:deep-research` skill tells Claude to share it if the system fails or the user has questions about access. Claude is also to share the requirement of a CoCounsel Legal subscription with the MCP connector enabled for the user's account, along with three Thomson Reuters policy links:

- Privacy: https://www.thomsonreuters.com/en/privacy-statement.html
- Terms: https://www.thomsonreuters.com/en/terms-of-use.html
- Accessibility: https://www.thomsonreuters.com/en/policies/accessibility.html